A trail-running app needs an agent that opens uploaded route files and runs a script to compute elevation gain. The developer's first attempt was a prompt line begging the agent to ignore its other abilities.

Configuration handles this in Claude Managed Agents. The prebuilt toolset `agent_toolset_20260401` has eight tools, and a bare entry enables all of them. To offer only `bash` (shell commands) and `read` (local files), turn the default off and opt in per tool:

```json
{
  "tools": [
    {
      "type": "agent_toolset_20260401",
      "default_config": { "enabled": false, "permission_policy": { "type": "auto" } },
      "configs": [
        { "name": "bash", "enabled": true },
        { "name": "read", "enabled": true }
      ]
    }
  ]
}
```

`write`, `edit`, `glob`, `grep`, `web_fetch` and `web_search` stay off, and the server denies a call to a tool that isn't enabled. The `auto` policy has the server evaluate each call; those it determines safe run without human review.